# Worked example: moving a team's Claude Code traffic onto an existing gateway

Priya administers tooling for a software team that already runs an LLM gateway, a service that forwards model requests to a provider. She wants Claude Code usage broken down by developer and held to a budget, both of which a gateway handles in one place.

She follows the four-step rollout, which is identical for any gateway product. First she deploys the gateway according to its own documentation and adds the provider credential, so that forwarded requests authenticate. Next she issues each developer a gateway credential. For the third step she pushes the base URL and a credential out through a managed settings file and the team's secrets tooling. Had the team lacked settings distribution, the developers would have set the variables themselves. Finally, everyone checks for the configuration in Claude Code, so that a distribution gap shows up before anyone relies on the gateway.

Priya then restricts local sessions on managed machines, which requires Claude Code v2.1.285 or later:

```json
{
  "allowedProviders": ["customEndpoint"],
  "env": {
    "ANTHROPIC_BASE_URL": "https://ai-gateway.example.com"
  }
}
```

A colleague asks whether the gateway now sees everything. Priya gives three examples of traffic that can still go directly to Anthropic:

| Traffic | Condition |
|---|---|
| Cloud sessions | The developer has a claude.ai login |
| Voice dictation audio | The developer has a claude.ai login and no gateway credential |
| Version checks and telemetry | Nonessential traffic has not been turned off |